**Bumping `version` on each Claude Code plugin release**

Setting `version` on a Claude Code marketplace plugin commits the maintainer to increasing it for every release, since users stay on their cached copy until the string changes. Consider a plugin that declares:

```json
"version": "1.0.0"
```

If new commits are pushed while this value stays the same, users don't receive them. The alternative is to omit `version` entirely. This bump-or-omit choice covers every install except plugins loaded in place from a local-path marketplace and plugins installed from a `command` source.